**Q: New to the Python Claude Agent SDK. Could someone show me a full, runnable example of a subagent with limited tools?**

Define the subagent as an `AgentDefinition` inside the `agents` dictionary of `ClaudeAgentOptions`, then pass the options to `query()`. All three names come from `claude_agent_sdk`.

```python
import asyncio
from claude_agent_sdk import query, ClaudeAgentOptions, AgentDefinition

async def main():
    async for message in query(
        prompt="Analyze the architecture of this codebase",
        options=ClaudeAgentOptions(
            allowed_tools=["Read", "Grep", "Glob", "Agent"],
            agents={
                "code-analyzer": AgentDefinition(
                    description="Static code analysis and architecture review",
                    prompt="You are a code architecture analyst.",
                    tools=["Read", "Grep", "Glob"],
                )
            },
        ),
    ):
        if hasattr(message, "result"):
            print(message.result)

asyncio.run(main())
```

The definition's `tools` list is the restriction: `code-analyzer` can read code but has no Edit, Write, or Bash. `allowed_tools` includes `Agent`, the tool through which Claude invokes subagents.